Nullable property types, written `?type` in PHP 8, become optional fields when the Claude PHP SDK infers a JSON schema for structured outputs from a model class. All non-nullable properties become required fields. In the class below, `name` is required and `email` is optional.

```php
use Anthropic\Lib\Concerns\StructuredOutputModelTrait;
use Anthropic\Lib\Contracts\StructuredOutputModel;

class Profile implements StructuredOutputModel
{
    use StructuredOutputModelTrait;

    public string $name;
    public ?string $email;
}
```